A sailing-trip planner gives Claude a `get_weather` tool that runs in the developer's own code. When the upstream weather service goes down, the function throws an exception, and the chat crashes with it.

The Claude Messages API has a way to report such failures to Claude. A tool that your code runs is a client tool, and its outcome goes back in a `tool_result` block inside a `user` message. When the tool throws an error during execution, put the error message in `content` and add `"is_error": true`:

```json
{
  "role": "user",
  "content": [
    {
      "type": "tool_result",
      "tool_use_id": "toolu_01A09q90qw90lq917835lq9",
      "content": "ConnectionError: the weather service API is not available (HTTP 500)",
      "is_error": true
    }
  ]
}
```

The `tool_use_id` matches the `id` of the `tool_use` block in which Claude requested the call. Send this message after an `assistant` message that holds the response's unchanged `content`.